# Worked example: going beyond the typed API in the Anthropic Go SDK

A developer using the Anthropic Go SDK meets three needs that the typed request and response structs do not cover: an extra body field, the response's status code, and an endpoint with no method of its own.

**An extra field and the status code.** Both are request options on an ordinary Messages call.

```go
client := anthropic.NewClient()

var response *http.Response
message, err := client.Messages.New(context.TODO(), anthropic.MessageNewParams{
	MaxTokens: 1024,
	Messages: []anthropic.MessageParam{
		anthropic.NewUserMessage(anthropic.NewTextBlock("What is a quaternion?")),
	},
	Model: anthropic.ModelClaudeOpus5_6,
},
	option.WithJSONSet("some.json.path", map[string]string{"my": "object"}),
	option.WithResponseInto(&response),
)
if err != nil {
	panic(err.Error())
}
fmt.Printf("%+v\n", message.Content)
fmt.Printf("Status Code: %d\n", response.StatusCode)
```

`option.WithJSONSet` writes an undocumented field into the JSON body at a location given in sjson path syntax; the path here is a placeholder. `option.WithResponseInto` stores the raw HTTP response in `response`, so `response.StatusCode` and `response.Header` become readable alongside `message`.

**An endpoint without a typed method.** The client exposes HTTP verbs directly, such as `client.Get` and `client.Post`.

```go
params := map[string]any{"my": "object"}
var result []byte
err = client.Post(context.Background(), "/unspecified", params, &result)
if err != nil {
	panic(err.Error())
}
```

The map qualifies as `params` because `encoding/json` can serialize it. An `io.Reader`, a `[]byte` or a "...Params" struct from the library would also be accepted. The developer chose `[]byte` for `result`, and could have used an `*http.Response`, an object that `encoding/json` can deserialize, or one of the library's models. Retries and other `RequestOptions` configured on `client` remain in force for this call.